**Q: Which steps take a Clinical Trial Forecast report from phase 2 results to the effect expected in the forecast trial?**

The style guide for Anthropic's Clinical Trial Forecast skill (in `anthropics/life-sciences`) lists six, each used where it applies:

- The observed phase 2 delta and its sampling error.
- The selection correction, also called the winner's-curse correction.
- The retention or attenuation of the effect from phase 2 to phase 3, with its calibration on precedent pairs.
- The design-change penalties.
- The translation to a second co-primary endpoint.
- The reference arm for a head-to-head comparison.

Not every forecast needs all six, because the guide includes each step only where it applies. Together they make up the derivation that the guide places at the centre of the Summary, narrative and appendix.